**I've heard output styles are the strongest file-based way to steer Claude Code, stronger than CLAUDE.md. True?**

Yes, by Anthropic's account. Output styles are files in `.claude/output-styles/` that inject instructions directly into the system prompt. Anthropic says that because they sit there, they carry more instruction-following weight than CLAUDE.md, rules, skills, subagents or hooks, and that they should be used judiciously for that reason. They load at the start of every session, they never get compacted, and they are cached after the first request within a session.